Infrastructure and Advanced are two reference groups in `build-zoom-rest-api-app`, the Zoom REST API skill of the partner-built Zoom plugin in anthropics/knowledge-work-plugins. Infrastructure covers Zoom Rooms (`references/rooms.md`), SCIM 2.0 provisioning APIs (`references/scim2.md`), rate limit details (`references/rate-limits.md`) and QSS, the Quality of Service Subscription (`references/qss.md`). Advanced covers the GraphQL API, which is in beta (`references/graphql.md`), AI Companion (`references/ai-companion.md`), authentication (`references/authentication.md`), and OpenAPI specs, Postman and code generation (`references/openapi.md`).